**Q: I'm new to this, and my small shop mostly advertises on Meta and TikTok. What kinds of campaigns can Adspirer actually handle on those two?**

On Meta Ads, the Adspirer Ads Agent plugin supports image campaigns and carousel campaigns, along with audience management. On TikTok Ads, it covers in-feed campaigns and asset validation. Adspirer is a plugin in the Claude marketplace for managing ad campaigns through natural language, so on both platforms you work by describing what you want conversationally. The same plugin also manages Google Ads and LinkedIn Ads, each with its own set of supported features.